`Up`, pressed from the first line of the Claude Code input box, takes back the messages and commands you queued while Claude was working. Claude Code removes them from the queue and places them in the input box, one per line, ahead of any text you had already typed. From there, edit and press `Enter` to queue everything again as one entry, or clear the input box to drop it. Queued `!` shell commands come back only when the box is empty and nothing else is queued.